Running many parallel live queries is complex, and submitting one batch and collecting its results within 24 hours reaches the same result more simply and at lower cost for queries that need no real-time processing. "This frees up time for our engineers to work on more interesting problems," said Quora Product Manager Andy Edmonds, describing his company's experience with Anthropic's Batches API in the October 8, 2024 launch announcement.